`/singlestore-setup` is a slash command in the SingleStore plugin for Claude Code. It connects to SingleStore via the hosted MCP, and it has three further jobs: verifying OAuth sign-in, selecting an organization and reporting capabilities. The command is one of four in the plugin, which SingleStore made and which includes a connector to `mcp.singlestore.com`.

```
/singlestore-setup
```